**Anthropic Interviewer: are my answers used for anything internally? What about my account info?**

Both can be. Anthropic Interviewer is the research survey tool offered on consumer products such as Claude Free, Pro, and Max. If you completed your session on or after September 29, 2026, Anthropic may use the responses you gave, along with your account information, for research and improvements. The permitted use reaches your account information as well as the words you provided in the interview. Sessions completed at other times are described in a separate Anthropic Privacy Center article, so check your completion date before relying on this answer.